**An allowlist for the garage software's outgoing queue**

A car-repair shop's assistant looks up parts and drafts estimates through Claude Managed Agents. Its backend buffers everything it wants to send to the session. The developer wants a filter that lets through only what the session will take once spending has hit the limit.

A session at its budget cap accepts four event types, called settle events:

- `user.tool_confirmation`
- `user.tool_result`
- `user.custom_tool_result`
- `user.interrupt`

Anything that starts new work, `user.message` included, comes back as a 400, so the filter should hold those items in the buffer.

Acceptance does not mean progress. None of the four resumes a session paused with `stop_reason: budget_reached`, and an interrupt sent while all threads are paused at the cap is simply ignored. The estimates continue only after the session's budget is set above the consumed list cost or removed.